# Worked example: keeping a local copy of a memory up to date on Amazon Bedrock

A developer keeps a local copy of one memory and wants to refresh it only when the stored text changes. She uses the beta Retrieve a Memory endpoint of the Claude API on Amazon Bedrock, which answers with a `BetaManagedAgentsMemory` object. That object represents a text document located at a path within a memory store.

**Headers.** On each request she sends `anthropic-version: 2026-10-21` and `anthropic-beta: managed-agents-2026-04-01`. Both headers are optional on this endpoint; the first takes a string and the second takes an array of `AnthropicBeta` values.

**First fetch.** She retrieves the memory with its text. The 200 response gives her `id`, `content_sha256`, `content_size_bytes`, `created_at`, `memory_store_id`, `memory_version_id`, `path`, `type` (set to `"memory"`), `updated_at` and `content`. She writes `content` to disk and records `content_sha256` beside it.

**Later checks.** To look for changes, she adds `view=basic`, which leaves the text out of the response:

```bash
curl "https://bedrock.$AWS_REGION.amazonaws.com/anthropic/v1/memory_stores/$MEMORY_STORE_ID/memories/$MEMORY_ID?view=basic" \
    -H 'anthropic-version: 2026-10-21' \
    -H 'anthropic-beta: managed-agents-2026-04-01' \
    --aws-sigv4 "aws:amz:$AWS_REGION:bedrock" \
    --user "$AWS_ACCESS_KEY_ID:$AWS_SECRET_ACCESS_KEY" \
    -H "x-amz-security-token: $AWS_SESSION_TOKEN"
```

This time `content` is `null`. The `content_sha256` and `content_size_bytes` fields are present regardless of the view, so she has what she needs for the comparison.

**Decision.** When the returned `content_sha256` matches the recorded one, she keeps her local file. When it differs, she repeats the request without `view=basic`, overwrites the file with the new `content`, and records the new `content_sha256`.